**Reviewing a design doc that says "IAM governs our agents continuously" for Managed Agents on Claude Models on Google Cloud (Anthropic managed). True?**

That sentence needs correcting. Managed Agents does work on this platform, through its SDK client (for example `AnthropicGoogleCloud` in Python, in beta). Access, however, is checked when a session or deployment is created, not while it runs. Removing an identity's role stops neither a session nor a deployment that already exists.

The doc should name explicit stop actions. A running session gets a `user.interrupt` event sent by itself, and a deployment gets paused or archived. While reviewing, also check whether the design relies on MCP tunnels, since they aren't available on this platform.